**Worked example: three contributors check the Claude for Open Source Program criteria**

Anthropic's Claude for Open Source Program offers 6 months of free Claude Max 20x to open-source contributors who apply. Several of its categories have numeric thresholds. Three hypothetical developers show how the numbers work.

*Asha publishes libraries.* Her npm package gets 130,000 downloads a month and her PyPI package gets 80,000. For maintainers and library authors, the program counts combined monthly downloads across any registry (npm, PyPI, crates.io, RubyGems, or similar) and sets the bar at 200,000. Her total of 210,000 clears it. She could also have met this category with 500 or more dependent repos, or with 100 or more dependent packages.

*Ben sends fixes to other projects.* Over the last 12 months he had 125 pull requests merged, but 35 went into his own repositories. The active contributor category counts only pull requests he authored that were merged into repos he doesn't own, and asks for 100 or more in that window. His count is 90, which falls short.

*Carla runs a project that accepts outside code.* In the last 12 months, 23 different people from outside had pull requests merged into one of her repos. The community builder category asks for 20 or more unique external contributors with merged pull requests in a single repo over that period, so she meets it. The measure counts distinct people, which means a contributor with ten merged pull requests still counts once.